The cloud provider's audit log shows Anthropic's calls to a customer-managed encryption key (CMEK) once the key, attached to a Claude Platform workspace, takes effect. For a Google Cloud KMS key, Cloud Logging records this use when Cloud KMS Data Access audit logs (Data Read and Data Write) are turned on. Those logs are off by default.